**Someone approved a pull request they had asked Claude to open. Shouldn't GitHub block that?**

*We require a review, and with the old Claude in Slack the requester could never self-approve.*

That held under Legacy, the earlier Claude in Slack, because the asker was the PR's author. Pull requests that Claude Tag opens are authored by the Claude GitHub App. Required-review branch protection therefore still demands a human approval, but GitHub blocks only the PR's author from approving, and the asker is no longer the author. The person who made the request can approve it.

To make sure a second person reviews Claude Tag's work, require two approving reviews in the branch protection rule, and dismiss stale approvals on new commits.